A shell command that moves into a folder and wipes its contents, such as the one below, can be refused in a Claude Desktop Code session without any prompt:

```bash
cd build && rm -rf *
```

Version 6.28899.2, released 2026-11-19, introduced this refusal for Auto and Bypass permissions modes, and in those modes it also made a larger set of shell commands ask before running. Both behaviors apply only when the managed configuration key `blockReadsOutsideWorkingDirectories` is on.